# Troubleshooting: a site or a build can't be reached from Claude Code

These entries describe behavior that arrived in Claude Code 2.1.359 (January 5, 2027). Run `claude --version` to see which version is installed.

**WebFetch gives up after about 10 seconds.** WebFetch is the tool that Claude uses to retrieve web pages. Version 2.1.359 shortened its wait for a site that doesn't accept a connection to 10 seconds, where it had waited up to 30. To use a different limit, set the `CLAUDE_CODE_WEBFETCH_SILENCE_MS` environment variable, which replaces it.

**WebFetch refuses a host.** WebFetch has a domain safety check that refuses some hosts. The release rewrote the error for this case to state two things: Claude Code itself blocks the host, and the site was not contacted. Such an error tells you nothing about whether the site is up, so there is no point in looking for the request on the server's side.

**A `claude -p` run didn't reach a site, and you saw no prompt.** Look at the `permission_denials` field in the run's JSON output. In 2.1.359 this field began listing each site that the sandbox blocked and that nobody could be asked about.

**Your own Bazel builds on macOS are offline after Claude ran Bazel.** When Claude runs Bazel inside Claude Code's macOS sandbox, it starts a Bazel server. Left running, that server keeps your own builds offline. Version 2.1.359 started telling Claude to shut down the server it starts. If your builds still have no network after a sandboxed Bazel run, check whether that server is still running.